**Where Claude Code's OAuth and API Console URLs moved**

Before January 14, 2026, the OAuth URLs and API Console URLs in Claude Code pointed to console.anthropic.com. Version 2.1.7 changed them on that date, so users on the new version met a different domain in those addresses. The domain that took over from the old one was platform.claude.com.